"Claude for small business" is a collection on Claude Academy, found at https://academy.claude.com/collections/small-business. It gathers resources that are meant to help a small business get the most out of AI. The collection is aimed at the millions of small businesses that already use AI every day for work such as managing finances and developing marketing materials, and through that work provide essential goods and services to their customers and communities.